**From package manager to parsed settings in the Zoom Meeting SDK Windows reference**

Within the partner-built Zoom plugin in Anthropic's knowledge-work-plugins GitHub repository, the Meeting SDK skill keeps a reference file for Windows. It describes itself as a complete reference for the Zoom Meeting SDK on Windows, including dependencies, Visual Studio setup and troubleshooting. The jsoncpp library links its tooling, its build template and its sample code.

The chain starts with vcpkg, the package manager for C++ that supplies jsoncpp and curl. It is fetched with `git clone https://github.com/Microsoft/vcpkg.git C:\vcpkg`. After `cd C:\vcpkg`, the developer runs `.\bootstrap-vcpkg.bat` and then `.\vcpkg integrate install`.

The CMakeLists.txt template, offered as an alternative to Visual Studio project properties, then finds and links the packages. It needs CMake 3.16 or newer and requires C++11.

```cmake
find_package(jsoncpp CONFIG REQUIRED)
find_package(CURL REQUIRED)

target_link_libraries(YourApp
    sdk.lib
    JsonCpp::JsonCpp
    CURL::libcurl
)
```

Header paths in the template are `SDK/x64/h` and its `meeting_service_components` and `rawdata` subfolders, while `SDK/x64/lib` and `SDK/x64/bin` are the link directories.

In application code, jsoncpp reads `config.json`, whose five string fields are `sdk_jwt`, `meeting_number`, `passcode`, `video_source` and `zak`. The sample function `LoadConfig()` includes `<json/json.h>`, streams a `std::ifstream` into a `Json::Value` and extracts the first three fields with `.asString()`. It turns the JWT into a `std::wstring` for the SDK and converts the meeting number with `std::stoull`. A missing file or a parsing failure leads to an error message on `std::cerr`.